**Q: The Claude for commerce reference covers more systems than my small shop has. Should I comb through the tool list and system prompt deleting the leftovers?**

Use the configuration flags for that. Claude for commerce is an open-source blueprint whose shopping agent and merchant agent each reach a business's systems through a backend interface, and it provides flags to switch off the systems that you don't have. Turning one off has two effects: the tools for that system drop out of the agent, and so do its lines in the prompt. Setting these flags is one of the steps of adapting the reference by hand. The other steps are implementing the backend interface over your services and setting the brand name, assistant name, and voice.